**First matching connection wins in a Claude Tag bundle**

When several connections in a Claude Tag bundle match a request's host, Claude picks the first. A second Google Cloud connection sharing a host with an existing one would go unused for that host, even with a different provider or service account. Three fixes exist: drop the host from the new connection's **Allowed Google hosts**, pick a different bundle, or hand the host over by first trimming the older connection's **Allowed hosts** in **Edit connection**. Until the overlap is gone, the **Connect a Google Cloud identity** dialog refuses to connect.